Sorting the Google Cloud IAM permissions of Claude Models on Google Cloud (Anthropic managed) into read-only and the rest takes one look at the part after the dot. If it is `get` or `list`, as in `files.list`, the permission is read-only; `messageBatches.cancel` is not. Every permission has a place where it is checked, which is a workspace or the Anthropic organization. This naming pattern, a resource followed by a verb, is the short form `resource.verb`.